**Can I reuse Claude Haiku 5.5 thinking blocks under a different account?**

*We saved some conversations, including the thinking blocks, and want to replay them from another team's account. Will that work?*

It depends on how the two accounts relate. Thinking blocks are the parts of a response that carry the model's thinking, and those generated by Claude Haiku 5.5 are tied to their origin. They function in the account that produced them and in an account linked to that one, and nowhere else.

If the other team's account is linked to yours, the blocks work there. If it is an unrelated account, the saved Claude Haiku 5.5 thinking blocks will not work in it.